`/market-trends`, the slash command for researching industry trends in the research-agent demo of anthropics/claude-agent-sdk-demos, specifies the shape of its report under an "Output Format" heading. The report has four sections in a numbered order:

```markdown
1. Executive Summary (key trends at a glance)
2. Detailed Trend Analysis
3. Implications and Recommendations
4. Sources and Methodology
```